**I want the whole life of a Claude Tag Bundle scripted, from creation through removal. Which steps stay in the web app?**

The two ends of the lifecycle are handled in claude.ai. Organization owners and Claude Tag admins create a Bundle there, and claude.ai is the only place where a Bundle can be deleted. A Bundle, for context, is a named set of access such as connectors, repositories, and credentials that Claude uses in Slack.

What you script with the Claude Tag API (beta, Claude Enterprise organizations only) is the middle: attaching a Bundle to a channel or workspace, detaching it, and changing parts of it, such as its instructions or its GitHub repositories. Detaching removes one attachment, so don't mistake it for deleting the Bundle.